**The `API:` line in `claude self-hosted-agent-proxy doctor` fails, but it says nothing about the key or a blocked address. Now what?**

When the failure isn't about the Agent Proxy key, an address that the environment doesn't allow, or an IP address outside the organization's allowed range, start with connectivity. Check that the self-hosted Agent Proxy's machine reaches the Anthropic API, testing from that machine and not from your own computer. Then wait, and run `doctor` again as the proxy's account. If the `API:` line still fails on the later run, contact your Anthropic account team.